Creating the first override on a rate limit group raises a practical problem: a Claude workspace's default rate limit list contains only groups it already overrides, so the new group's `rate_limit_id` isn't there. The fix in the Admin API's Rate Limits API is to request `/v1/organizations/workspaces/{workspace_id}/rate_limits` with `include_inherited=true`. The response then covers the groups whose limits can be set, and you can copy the ID from the matching entry.